"We'll just switch over the workspace we already have," says the lead developer of an architecture firm's internal bid-writing tool. The firm runs the tool on Claude Platform on AWS under a Legacy Zero Data Retention (ZDR) arrangement.

That plan won't work for Enterprise Frontier Safeguards (EFS, in beta). In the Claude Console, an existing workspace on **Legacy ZDR** shows the **Enterprise Frontier Safeguards** card as **Ineligible**, and the card can't be selected. An organization with this arrangement has to create a new workspace and select the card during creation.

The bid-writing tool shouldn't move right away. Its traffic stays on the existing workspaces until the setup check is finished. During that check, only test requests with no sensitive data go to the new workspace, because until the bucket selection takes effect, Sealed Safety Data (encrypted prompts, responses, and model reasoning) might go to Anthropic-managed storage.